**Q: Aren't `localhost` and `127.0.0.1` interchangeable for the sign-in callback in Claude Desktop on 3P? I was going to pick `localhost` because it reads better.**

Let your identity provider's registration decide. The `redirectHost` attribute of the `inferenceIdpOidc` object in Claude Desktop on third-party (3P), available since version 2.7032.0, is an enum with two values, `127.0.0.1` and `localhost`. Choose `localhost` only if the redirect URI registered at your identity provider specifies it.

With a fixed `redirectPort`, for example, a registration of `http://localhost:<port>/callback` goes with `redirectHost` set to `localhost`. If you registered `http://127.0.0.1:<port>/callback`, you have no reason to select `localhost`.